**The `--scope` flag of `claude plugin marketplace remove`**

`--scope <scope>` limits Claude Code's `claude plugin marketplace remove` command to a single settings scope: `user`, `project`, or `local`. Leave the flag off and the marketplace's declaration is removed from every scope.

```bash
claude plugin marketplace remove your-marketplace --scope project
```

When the chosen settings file doesn't declare that marketplace, the command fails with a message such as `Marketplace 'your-marketplace' is not declared in project settings. Omit --scope to remove it from all scopes.` If the scope you name is the last one declaring the marketplace, its plugins get uninstalled.